"I don't have time for an interview. Can't it just draft the letter?" A partner at a boutique copyright firm types this while setting up `ip-legal`, the intellectual property plugin in anthropics/claude-for-legal.

The plugin's cold-start-interview skill gives Claude an explanation to offer when a user pushes back on the time cost. Every command in the plugin reads from the configuration that the interview writes, so a generic configuration produces generic output: a generic enforcement posture, a generic approval chain and a generic clearance threshold.

What changes the result, the skill says, is telling the plugin how the practice actually works. That means the partner's real approval chain, the real trigger for sending a cease-and-desist letter, and the real brand watch list. In the skill's words, this is the difference between "a legal AI tool" and "a tool that works the way you work."